A developer of a warehouse inventory agent wrote a validator that checks the conversation before each Claude API call. It raises an exception unless the last assistant turn opens with Claude's reasoning. Since she changed the reasoning mode on Claude Opus 4.6, the validator has been rejecting conversations.

Her check encodes a rule of extended thinking, the mode with `thinking.type` set to `"enabled"` and a `budget_tokens` value. There, the final assistant turn must start with a thinking block, the content block that holds the reasoning. Adaptive thinking, selected with `thinking={"type": "adaptive"}` in the Python SDK, has no such requirement: the final assistant turn can start with any block.

She removes the check for requests that use adaptive thinking. If another part of the agent stays on Claude Haiku 4.5, which has only extended thinking, the rule still applies to its requests that enable thinking.